# The Message Batches API: many requests, one submission

The Message Batches API on Claude Platform processes multiple Messages API requests at once. A developer collects a set of Message creation requests and submits them together as a Message Batch with `POST /v1/messages/batches`. This passage describes the beta version of that endpoint.

Processing begins immediately once the batch is created. A batch can take up to 24 hours to complete, so an application that submits one should not count on a quick answer.

The request body has a `requests` array holding at least 1 and at most 100,000 items. Every item is an individual request to create a Message, and it has two parts. The `params` object carries the Messages API creation parameters for that one request. The `custom_id` string is a label that the developer chooses.

The label matters because results may be given out of request order. The third result is not necessarily the answer to the third request, and `custom_id` is what ties each result to its request. It must be unique within the batch and match `^[a-zA-Z0-9_-]{1,64}$`, which allows 1 to 64 letters, digits, underscores or hyphens. A value like `review_0042` passes, while `review 0042` fails because of the space.

Inside `params`, `max_tokens` sets the maximum number of tokens to generate before stopping. It is an upper bound, and the model may stop before reaching it. Different models have different maximum values for `max_tokens`, so a batch that names several models in its requests has to respect each model's own limit.